`/cost` and `/usage`, short for `GET /v1/organizations/analytics/cost` and `GET /v1/organizations/analytics/usage` in Anthropic's Usage and Cost Analytics API, have narrower coverage for organizations on seat-based Claude Enterprise plans. For those organizations both endpoints reflect usage credits only. Dividing cost by tokens may therefore fail to produce per-token rates. When it does fail, the rates need another origin, such as asking the project's owner for the current ones.